# How to run tool calls safely from a streamed Claude response

These steps apply to applications that stream Claude Messages API responses containing `tool_use` blocks, the content blocks that carry tool calls.

**1. Collect the input.** Append each `input_json_delta` fragment (its `partial_json` string) to a buffer for that block's `index`.

**2. Parse when the block closes.** On `content_block_stop`, parse the accumulated string. Pydantic's partial JSON parsing or the Anthropic SDK streaming helpers can do this work, and the Python and TypeScript helpers also surface parsed `input` while it is still streaming.

**3. Read the stop reason from `message_delta`.** The message in `message_start` has empty `content`, initial `usage` and `stop_reason: null`. The real value comes later, in an event shaped like `{"type": "message_delta", "delta": {"stop_reason": "end_turn", "stop_sequence": null}, "usage": {"output_tokens": 15}}`.

**4. Execute only on `tool_use`.** With strict tool calls, input might land in one go at the end of the call, and the block may stay open without a `content_block_stop`. No further block comes after an open one. Whether to run tools depends on the stop reason being `tool_use`.

This Python sketch takes already-parsed event data from a direct integration:

```python
import json

def tool_inputs_to_run(events):
    buffers, inputs, stop_reason = {}, {}, None
    for e in events:
        if e["type"] == "content_block_delta" and e["delta"]["type"] == "input_json_delta":
            buffers[e["index"]] = buffers.get(e["index"], "") + e["delta"]["partial_json"]
        elif e["type"] == "message_delta":
            stop_reason = e["delta"].get("stop_reason") or stop_reason
        elif e["type"] == "error":
            raise RuntimeError(e["error"])
    if stop_reason == "tool_use":
        inputs = {i: json.loads(s) for i, s in buffers.items() if s}
    return inputs
```

The sketch defers parsing until the stop reason is known, so it never waits on a block that stays open.

**5. Place error handling correctly.** The `error` branch above suits raw HTTP only. An Anthropic SDK does not pass that event along: it ends the stream, and the reading code receives an error.